Streaming classifiers in the Claude Messages API can step in when there is a possible policy violation. A response stopped this way has `stop_reason` set to `"refusal"`. For more than that one word, a developer reads the structured object in `stop_details`, which has a `type` of `"refusal"`, a policy `category` and a human-readable `explanation`. Code must allow for `stop_details` being `null`, which happens whenever the stop reason comes with no additional detail.